**Briefing: repair and OCR tools in the research-agent PDF skill, with their license status**

*Subject.* The PDF skill's advanced reference, `research-agent/.claude/skills/pdf/REFERENCE.md` in Anthropic's anthropics/claude-agent-sdk-demos repository, gives troubleshooting recipes and then a license list for eight tools. This briefing sets two of the recipes beside that list.

*Repairing a corrupted PDF.* The tool named for repair is qpdf, run from the command line. The first command is `qpdf --check corrupted.pdf`, and the second is `qpdf --replace-input corrupted.pdf`. The reference lists qpdf under the Apache License, which it also gives for pdfjs-dist.

*Reading a scanned PDF.* A function called `extract_text_with_ocr` applies OCR (optical character recognition). It converts the PDF to images, recognizes the text of each image, joins the pieces into one string and returns it:

```python
import pytesseract
from pdf2image import convert_from_path

def extract_text_with_ocr(pdf_path):
    images = convert_from_path(pdf_path)
    text = ""
    for i, image in enumerate(images):
        text += pytesseract.image_to_string(image)
    return text
```

Neither `pytesseract` nor `pdf2image` is among the eight tools in the license list.

*The other six entries.* Both pypdf and reportlab are shown with the BSD License, while pypdfium2 has the combined Apache/BSD License. The MIT License is given for pdfplumber and for pdf-lib. The remaining entry, poppler-utils, is under the GPL-2 License, which makes it the single GPL-licensed item in a list made up of pypdf, pdfplumber, pypdfium2, reportlab, poppler-utils, qpdf, pdf-lib and pdfjs-dist.